A grade tells you that a Claude app passed or failed an eval case, while checking how it got there takes the messages, tool calls and tool results of that case. The claude-api skill's eval report lets you click through to them only if the runner saved a transcript per case. Skip that step in any variant, `baseline` or `v<N>`, and its behaviour can't be audited from the report. The transcripts go in the variant directory as `traces/<id>_rep<k>.json`.